**A connected session drops after a policy change**

Suppose you are steering a local Claude Code session from your phone or a browser through Remote Control, and your organization changes its policy so that the feature is no longer allowed. Claude Code does not leave the existing connection up. It disconnects Remote Control and explains why with the text "Remote Control was turned off by your organization's policy", which identifies the cause as a policy that changed while you were connected.